`cma-dispatcher preflight` takes different flags depending on the platform of the Claude Managed Agents sandbox install. With the environment key, id and base URL variables set:

```sh
cma-dispatcher preflight -namespace cma -skip-network-probe -claim-mode direct -api-version auto   # GKE
cma-dispatcher preflight -namespace cma -skip-network-probe   # eks, generic
```

`-skip-network-probe` is required on every platform until the network probe exists. On GKE the check additionally fails if the Agent Sandbox add-on's schema is too old to store `networkPolicyManagement`.